**Prop lengths that fail a `ui.render` hook**

A `ui.render` hook in a Claude Code mod fails when the tree it returns has certain props that are too long. The limit is 10,000 characters for a `Code` element's `language` or `path`, a `Select` option's `value`, and a `Client` element's `module`. For a `Link` element's `href`, the limit is 2,048 characters. The consequence falls on the hook that returned the value.